Someone researching ancestors starts adding a family-tree site's connector in Claude, is sent to Claude's approval page, and never gets approved. The site currently shows a blank screen and discards everything about the attempt.

In sign-up from a connector (signing in with Claude is a beta service), the site's sign-in request goes to `auth.claude.com` to ask who the person is. When that request returns `access_denied`, the connection attempt is still open. The authorization server keeps Claude's saved request, the one asking for access to the person's account, and shows the site's login page with a way to cancel.

From there the researcher can log in another way. If they cancel, the server redirects to the `redirect_uri` from Claude's request, with the `state` from Claude's request and `error=access_denied`.